**Q: Am I right that Brendan MacLean's debugging skill for Skyline is meant to make Claude find the cause of a bug before it tries a fix?**

Yes. The debugging skill is designed to pull Claude out of what MacLean calls "guess and test" mode and push it toward root cause analysis before any fix is attempted. MacLean is principal developer of Skyline, the protein analysis software from the University of Washington's MacCoss Lab, and this is one of his most-used Claude Code skills. Skills, an open format for giving agents expertise, can be triggered manually or automatically, and he tunes his most critical ones with explicit conditions. The debugging skill's description reads "ALWAYS load when investigating bugs, failures, or unexpected behavior."